**We assumed non-model errors at wake-up were a primary-thread thing. Do subagent threads need the same handling?**

They do. In a Claude Managed Agents (beta) session with async tools, an `exhausted` error from outside a model request can hit any thread while the server is starting to run it again, and the primary thread has no special claim to it. An `exhausted` error is a `session.error` event whose `retry_status` has the type `exhausted`.

Timing matters as well: the restart can be the moment right after you send an answer to a waiting call or send a message. The thread then goes idle, with either `requires_action` or `retries_exhausted` on the idle event, so watch for that event after each input you send.